**Eight agent tools with their own configuration**

Eight agent tools have individual configuration attributes when Terraform reads a Managed Agents agent on Amazon Bedrock. They are `read`, `write`, `edit`, `glob`, `grep`, `bash`, `web_fetch` and `web_search`. Each one is a read-only nested attribute of the same list, `tools.agent_toolset_20260401.configs`, which the Anthropic Terraform provider (public beta) returns from its `anthropic_beta_bedrock_agent` data source.

```
tools.agent_toolset_20260401.configs.bash
tools.agent_toolset_20260401.configs.web_search
```